**`enabled` in the `web_search` and `write` tool configs**

`enabled` is an optional Boolean that appears in both the `web_search` and `write` configs under `tools.agent_toolset_20260401.configs` in the Anthropic Terraform provider's `anthropic_beta_bedrock_agent` resource, a Managed Agents agent on Amazon Bedrock. It sets whether that particular tool is enabled and available to Claude. Its value overrides the setting in `default_config`, the block that holds the defaults for the toolset's tools.

```terraform
web_search = {
  enabled = false
}
```